**What a transcript viewer can show for a Claude reply**

A transcript viewer is a small interface that displays each turn of a test conversation. When the conversation runs on Claude through the OpenAI SDK compatibility layer, which Anthropic provides chiefly for trying out and comparing models on the Claude API, the viewer's layout depends on which response fields carry data.

The reply itself lives in `choices[].message`. Three of its fields have full support, and each maps to a part of the screen. `role` labels the speaker, `content` fills the text bubble, and `tool_calls` feeds a panel listing any tools the model asked to call.

Two other message fields should have no widget at all. `choices[].message.audio` is always empty, so a playback control would never have anything to play. `choices[].message.refusal` is always empty as well, so a "declined" badge driven by that field would never light up, whatever the reply says.

A footer can show the size of the exchange. The layer fully supports `usage.prompt_tokens`, `usage.completion_tokens` and `usage.total_tokens`.

This Python function builds the viewer's data from a `response` returned by the OpenAI Python SDK's `client.chat.completions.create` call:

```python
def to_card(response) -> dict:
    message = response.choices[0].message
    return {
        "speaker": message.role,
        "text": message.content,
        "tools": message.tool_calls,
        "tokens_in": response.usage.prompt_tokens,
        "tokens_out": response.usage.completion_tokens,
        "tokens_all": response.usage.total_tokens,
    }
```

The function omits `refusal` and `audio` on purpose, since neither would add information to the card.